# Code review: a Managed Agents setup in the Anthropic Terraform provider

A pull request adds a skill and a vault credential using the beta Anthropic Terraform provider. The relevant lines:

```hcl
variable "tracker_token" {
  type = string
}

resource "anthropic_skill" "triage" {
  # other arguments omitted
  file {
    path    = "triage/SKILL.md"
    content = var.skill_text
  }
}
```

The author notes that `var.tracker_token` is a long-lived static token passed to `token_wo` on an `anthropic_beta_vault_credential`.

**Comment 1, on `tracker_token`.** The `token_wo` argument is write-only, like `secret_value_wo`: its value reaches the API and stays out of state and plans. Please add `ephemeral = true` to the variable that supplies it.

**Comment 2, on the credential type.** Does the tracker service support OAuth? If so, switch to an `mcp_oauth` credential with a refresh token, which is preferable to a static token that lives a long time.

**Comment 3, on `content`.** A skill file written as `content` is saved in state, the plain-text record that Terraform keeps. Pointing `source` at a file on disk leaves just a hash there:

```hcl
file {
  path   = "triage/SKILL.md"
  source = "skills/triage/SKILL.md"
}
```

Set one of the two arguments, never both.

**Comment 4, on CI.** Our pipeline posts plans as pull-request comments. Plan output shows configured values just as state does, in comments and CI logs alike. The agent's system prompt, custom tool schemas, and memory content are held in state too, so expect reviewers to see them in plans unless they are marked as sensitive.